An admin who wants to know how much Claude Desktop usage belongs to each client can get that breakdown if people record the client on their Cowork projects. Organizations running Claude Desktop on a third-party cloud can do this with a beta feature that splits usage according to tags filled in on each project, with client being one possible tag. Anthropic calls the feature Cowork usage tags.